From a terminal, one command shows whether your organization has the Compliance API enabled. Put an API key in `ANTHROPIC_API_KEY`, send it as `Authorization: Bearer`, add the `anthropic-version: 2026-10-21` header, and request the URL with no identifier or request body:

```bash
curl https://api.anthropic.com/v1/organizations/compliance_settings \
    -H 'anthropic-version: 2026-10-21' \
    -H "Authorization: Bearer $ANTHROPIC_API_KEY"
```

This curl command calls the Claude API's Get Compliance Settings endpoint, one of the beta organization endpoints.